Mei's server refuses perfectly good calls. One has the argument `"Hello, 世界"`, and another has `42` in the header and `42.0` in the body. Her check compares raw strings.

The Model Context Protocol (MCP) Streamable HTTP transport, revision 2026-07-28, covers both cases. Values that aren't header-safe arrive Base64-encoded between the sentinel markers `=?base64?` and `?=`:

```text
Mcp-Param-Greeting: =?base64?SGVsbG8sIOS4lueVjA==?=
```

For `Mcp-Name` and `Mcp-Param-{Name}`, the headers that permit this encoding, a server MUST decode the value first and only then compare it with the body. For integer parameter values, a server SHOULD compare numerically rather than as strings, which makes `42.0` and `42` equal. Mei adds a decode step ahead of the comparison and parses integer parameters as numbers.